Reconstructing both API traffic and Claude Console changes takes two sources on Claude Models on Google Cloud (Anthropic managed). Requests routed through the `claude.googleapis.com` service are the only ones your project's Cloud Audit Logs can cover. Those logs note, as Admin Activity, that a person opened the Claude Console, yet they may not capture what the person did next. For the changes made there, turn on the Compliance API and read its Activity Feed alongside Cloud Audit Logs.